**Why a teammate keeps running when it should be shutting down**

A delay between the start of a shutdown and the moment a teammate actually stops is expected. Whatever request or tool call is in progress gets completed first, and only afterward does the instance shut down. The wait is a known limitation in Claude Code agent teams, the experimental feature (enabled with `CLAUDE_CODE_EXPERIMENTAL_AGENT_TEAMS=1`) where multiple Claude Code instances work as teammates under one lead.